**Card: launcher didn't start Claude Code during setup**

`Your organization's launcher on <host> didn't start Claude Code during setup` is the card that Claude Desktop on 3P shows when the version check on an SSH host failed before its time limit. In that check, Claude Desktop's remote server runs the corporate launcher with the Claude Code engine's path and `--version`. The Code session starts only if the run ends with status 0 within the limit, so any other result keeps the session from starting.